Tomasz maintains a morning startup script for a small translation agency. His draft checks whether the Claude app is running, starts it if it isn't, waits a few seconds, and only then tries to bring up a fresh conversation. The waiting step is fragile, and he would like to delete it.

He can, because Claude Desktop's `claude://` deep links already handle a closed app. When the operating system opens a `claude://` URL, it passes that URL to Claude Desktop. On macOS, Windows, and Linux, the system launches the app first if it isn't running. Claude Desktop then reads the URL's path and query parameters and navigates to the matching place inside the app.

On his Linux machines the whole routine shrinks to one command:

```
xdg-open "claude://claude.ai/new?q=Hello"
```

Here the path `/new` selects a new chat, and the query parameter `q` supplies the text placed in the prompt field.